**First time writing `gateway.yaml` for the Claude apps gateway. What goes in `jwt_secret`, and can I have more than one?**

`jwt_secret` is the required field of the `session` block, which shapes the bearer tokens the gateway mints after sign-in. The secret signs those HS256 tokens and needs at least 32 bytes of entropy. One way to generate it:

```bash
openssl rand -base64 32
```

Don't write the value directly in the file. Reference an environment variable or a file, which the gateway resolves at boot:

```yaml
session:
  jwt_secret: ${JWT_SECRET}
```

You can have more than one. The field accepts a single string or an array for rotation. In an array, the entry at index 0 signs tokens, and all entries verify them.